**`ContentBlockParamUnion` and `OfSearchResult` (Anthropic Go SDK)**

`anthropic.ContentBlockParamUnion` is a union struct for request content blocks in the Anthropic Go SDK for the Claude API. Setting its `OfSearchResult` member produces a `search_result` block, the block type that passes developer-retrieved text to Claude. The member takes a pointer, so the `anthropic.SearchResultBlockParam` literal is written with a leading `&`.

```go
block := anthropic.ContentBlockParamUnion{OfSearchResult: &anthropic.SearchResultBlockParam{
    Source:  "https://docs.example.com/auth",
    Title:   "Authentication",
    Content: []anthropic.TextBlockParam{{Text: "Send the API key in the Authorization header."}},
}}
```